**Q: Our organization has a pile of telemetry destinations and I only care about the ones tied to a couple of workspaces. How do I narrow the list with the Anthropic Terraform provider, and is there a limit on how many workspaces I can name?**

Set the `workspace_ids` argument on the `anthropic_telemetry_destinations` data source. It takes a list of workspace IDs (`wrkspc_...`) and returns only the destinations that cover at least one of those workspaces, so a destination doesn't have to cover all of them. You can send at most 100 IDs, and they go out as `workspace_ids[]`. Watch for lists built dynamically: an empty list matches nothing.

```hcl
data "anthropic_telemetry_destinations" "filtered" {
  workspace_ids = ["wrkspc_..."]
}
```